**Connectors for a competitive comparison in Claude Cowork**

Connectors let Claude work directly with your systems. You add one for each tool you want Claude to use, and you control permissions and access. Three fit a competitive comparison in Claude Cowork. Google Drive supplies the positioning doc, the messaging framework and the last comparison deck so the new one matches. Slack reaches the #competitive channel where the question came in and where the answer goes back. HubSpot, which is optional, adds win/loss notes and deal context.